A product manager on a Claude Team plan shared a launch project with a colleague who has since moved to a different group. She wants him off the project and figures that shelving it now and reopening it later will clear the member list.

Archiving won't do that. It leaves sharing permissions alone and removes nobody. Members, their permission levels, and the project knowledge (the documents and other content added to the project) are all kept, and unarchiving brings everything back exactly as it was. To revoke his access, he has to be removed in the project's sharing settings. As the project's creator, she opens the sharing menu, clicks his current role, and selects "Remove access."